**Does the canvas-design skill force all text to be tiny? I'm making something loud and I'm worried it will whisper.**

Small type is not mandatory. Anthropic's canvas-design skill requires text to be minimal and visual-first in every case, but it lets context decide the scale, which can run from whisper-quiet labels to bold typographic gestures. Its own example is that a punk venue poster might have larger, more aggressive type than the identity of a minimalist ceramics studio. The skill does lean one way on weight: it says that most of the time the font should be thin.